A developer who wants every new Claude Code conversation in VS Code to open in the same permission mode, such as Plan, can fix that choice in VS Code user or remote settings. The key is `claudeCode.initialPermissionMode`, and `plan` is one of its valid values, along with `default`, `manual`, `acceptEdits`, and `bypassPermissions`. Starting in Auto takes a different route, because `auto` is not a value this key accepts. Keep the key unset, click the mode indicator at the bottom of the prompt box, and choose **Auto** one time; the extension reuses that pick for later conversations.